Agent Battle, Anthropic's workshop where Claude Managed Agents play Minecraft, uses an outbound-only connection from each laptop. A participant's bot dials out to the event server, the shared deployment that relays traffic between the bots and the cloud agents. As a result, participants never create tunnels and nothing on their machines is exposed to the internet. The presenter runbook, HOST.md, credits this design for the event running on shared networks: "That's what makes this work on venue wifi."